**Which permissions for usage and cost reporting on Claude Models on Google Cloud (Anthropic managed)?**

There is one IAM permission per endpoint of the Usage and Cost Analytics API, which is in beta:

| Endpoint | Reports | IAM permission |
| --- | --- | --- |
| `/usage` | Token counts and request counts | `usageAnalytics.list` |
| `/cost` | Cost in USD | `costAnalytics.list` |

Both endpoints are available on Claude Models on Google Cloud (Anthropic managed). Reach them through the organization-level base URL and authenticate with Google Cloud credentials, which take the place of an Admin API key on this platform. A job that pulls both token counts and spend needs `usageAnalytics.list` as well as `costAnalytics.list`.